A developer maintaining a client library needs to pair each question a server asks with the answer the user gives. His first sketch gives every question an ID field and runs a loop to catch duplicates.

Model Context Protocol (MCP) proposal SEP-2322, Multi Round-Trip Requests (created 2026-02-03, status Final), removes the need for that loop. `inputRequests`, the field in which a server lists what it needs from the client, is a map. The authors discussed a single object told apart by an inner field such as the elicitation ID. They chose the map because its structure guarantees unique keys, so SDKs and applications need no explicit conflict checks.

```json
"inputRequests": {
  "github_login": {
    "method": "elicitation/create",
    "params": {
      "mode": "form",
      "message": "Please provide your GitHub username",
      "requestedSchema": {
        "type": "object",
        "properties": { "name": { "type": "string" } },
        "required": ["name"]
      }
    }
  }
}
```

Here `github_login` is the key. The current MCP specification is authoritative over this accepted proposal.